A developer at a podcast-transcription service wants a reporting job to read the audit log on Claude Platform on AWS. He assumes that the log can be sliced by workspace through IAM, so he writes a statement for `aws-external-anthropic:ListComplianceActivities` that names the production workspace's ARN.

The ARN has no effect there. `ListComplianceActivities` authorizes `GET /v1/compliance/activities`, the Compliance API's Activity Feed, which is an organization-wide audit log. The action is scoped to the account, so its statement has to say `Resource: "*"`.

He may not need a custom statement at all. Managed policies that carry the `List*` wildcard already include `ListComplianceActivities`, so a role with such a policy attached has the permission. In either case, the route returns an error until the organization has set up the Compliance API.